**Resumable Messages does not guarantee a token**

Enabling Resumable Messages, the beta Claude API feature that continues a paused turn in a later request, doesn't ensure that every stopped response can be resumed. The feature is intended for long responses. A short response might come back without a resumption token, the value that a later request sends to continue the turn. Applications should handle that case and not assume a token is always present.